Your login page is what a connector's authorization server shows when the person is logged out and Claude's request lacks `idp_hint=claude`. In sign-up with Claude (beta), clicking the page's Claude button starts your sign-in request, while any other login method leads to your permission screen. Place the Claude button beside the other options, because people who signed up with Claude have no password with you. Keep the page working, too, as some people never see Claude's dialog box.